The filter bar for a session browser at a car-rental company has been sketched with status, workspace, and product dropdowns. Before wiring it to the Compliance API, the developer checks whether every Claude Enterprise session can fill all three.

Metadata varies by endpoint family:

| Family | Returned by | Metadata |
| --- | --- | --- |
| Local (users' machines) | List and retrieve endpoints | Owner (`user.id` and email address), organization, workspace, `product_surface`, `created_at`, `updated_at` |
| Remote (cloud) | List endpoint | Owner, organization, status, timestamps, `product_surface`, `scheduled_task_id` |

The product dropdown works everywhere, since both families supply `product_surface`. A status filter makes sense only for remote sessions, because local sessions carry no `status`. Workspace is part of the local metadata, and `scheduled_task_id` is part of the remote metadata.